Three months into a Claude Enterprise deployment, a program manager at a retail chain is asked by her director whether people are using it enough. She has numbers but nothing to compare them against.

Anthropic's Claude Enterprise administrator guide suggests three activity targets, each paired with a place to measure it. Weekly active users should reach 70% of licensed seats, measured in the Admin Dashboard. Messages per user per week should be 25 or more, measured in Usage Analytics. Feature adoption of Projects and Artifacts should reach 40% of active users, measured in Feature Analytics. Projects organize conversations by topic, client or workflow, and Artifacts are documents, code, analyses and visualizations created within conversations.

With 500 licensed seats, for example, her weekly active user target is 350 people. The 40% feature target counts against active users rather than licensed seats.